Supabase, Neon, RDS and Aurora users count as PostgreSQL, while PlanetScale and Aurora MySQL users count as MySQL, in the dialect list of Anthropic's Data Analyst plugin. Snowflake, BigQuery, Redshift, Databricks SQL, SQL Server, DuckDB and SQLite each have their own entry, and an "Other" choice leads to a request for specifics. Claude is instructed to ask for the dialect only when it is not already known, then keep it for later queries in that session. The list and the instruction come from the plugin's `/write-query` skill.